**Mitochondrial cutoffs of 15 for neurons and 8 for other cells**

Cutoffs of 15 and 8 on `pct_counts_mt`, the mitochondrial percentage, let neurons pass with more mitochondrial content than other cells, which face the stricter value. The split depends on `cell_type` metadata already being present in `adata.obs`.

```python
neurons = adata.obs['cell_type'] == 'neuron'
other_cells = ~neurons
neuron_qc = apply_hard_threshold(adata[neurons], 'pct_counts_mt', 15, operator='>')
other_qc = apply_hard_threshold(adata[other_cells], 'pct_counts_mt', 8, operator='>')
```

Both numbers appear in an example from single-cell-rna-qc, the Bio-Research plugin skill in Anthropic's anthropics/knowledge-work-plugins repository.